A failed join that resembles an authentication problem in the Zoom Meeting SDK Web Client View may really be a passcode key problem. When the meeting has a passcode and the key for `ZoomMtg.join` is left out or given the wrong name, the failure looks like auth trouble. The Zoom plugin's Meeting SDK Signature Playbook gives the correct key, with its capital W, as:

```
passWord
```